The in-chat preview of a spreadsheet that Claude creates shows only its basic structure. The formulas, color-coding and formatting are in the real spreadsheet file. To see the complete output, the user should download that file and open it instead of relying on the preview. Opening the actual file is also how the user continues editing the spreadsheet, such as an event tracker built from email.